# Worked example: preparing a report with label blocking turned on

Dana's organization is on an Enterprise plan and blocks one Microsoft Purview sensitivity label for the Claude Office add-ins. She is signed in with her account in that Claude organization, so Claude does not read documents or email that carry the label.

She starts in Claude for Word with an unlabeled report. Claude reads the label from the document on her device, finds nothing blocked, and works normally. Dana attaches a PDF, and the pane answers "Restricted by your organization's access policy and not uploaded". Attached PDFs and files in current Office formats are checked along with the open document, and this message means the file's label is blocked or cannot be read. She attaches a different file.

Later she applies the blocked label to the report while the pane is still open. The label takes effect when she returns to the pane (a reload would do the same), and she sees "Claude is unavailable for this document". Her choices are to use a different document or ask her admin.

In Claude for Outlook, she asks for a search of her whole mailbox. One message she remembers is absent. Lists and searches drop email with a blocked label and email whose label cannot be read. With at least one label blocked, whole-mailbox searches also exclude Deleted Items and Junk Email, and listing subfolders may not work.

Finally, she asks Claude to forward an email that has a logo in its body. Claude cannot, because while any label is blocked it does not forward email with attachments, inline images included. Under the same condition, Claude would not read an attached PDF or current-format Office file with a blocked or unreadable label.